**Beta header for message threads: required on all requests**

Message threads, the beta feature that lets the Claude Messages API briefly keep a conversation on the server, are enabled by the beta header `message-threads-2026-08-12`. The header belongs on every request of a thread. That covers the create request that starts the thread, each continue request that adds new messages, and a replay, which is a new create request carrying the full conversation.

```
anthropic-beta: message-threads-2026-08-12
```